**Auto mode denies every action it checks after a classifier change**

Repeated denials in Claude Code auto mode can come from a classifier that never answers. When your provider can't serve the model you chose as reviewer, the default classifier doesn't step in; the checks fail and each checked action is denied. The setting to inspect is `CLAUDE_CODE_AUTO_MODE_MODEL`, supported from v2.1.302. Either delete it or give it the full ID of a model your provider does serve.